A developer weighing whether old reasoning should stay in a Claude API conversation can set aside worries about quality, since leaving it there has no negative effect on model performance. The real choice is between context space and caching. More of the context window is consumed, and in exchange the prompt cache can hit throughout the conversation. That exchange is what keeping thinking blocks from earlier turns amounts to on a model such as Claude Opus 5.5.